# The Video Source Class and Its Capability Callbacks

In the Zoom Video SDK for Windows, an application supplies its own video by writing a C++ class derived from `IZoomVideoSDKVideoSource`. The "Send Raw Video" example in the Zoom plugin of Anthropic's knowledge-work-plugins repository calls this class `VideoSource`. Its header includes `zoom_video_sdk_interface.h`, applies the `USING_ZOOM_VIDEO_SDK_NAMESPACE` macro, and overrides five callbacks: `onInitialize`, `onPropertyChange`, `onStartSend`, `onStopSend` and `onUninitialized`.

Two of these callbacks deal with capability, meaning the combination of width, height and frame rate held in a `VideoSourceCapability`. Their declarations are:

```cpp
void onInitialize(IZoomVideoSDKVideoSender* sender,
                  IVideoSDKVector<VideoSourceCapability>* support_cap_list,
                  VideoSourceCapability& suggest_cap) override;
void onPropertyChange(IVideoSDKVector<VideoSourceCapability>* support_cap_list,
                      VideoSourceCapability suggest_cap) override;
```

`onInitialize` delivers three things: a pointer to the `IZoomVideoSDKVideoSender` that will carry frames, a list of supported capabilities, and a suggested capability passed by reference. The example's constructor starts from 1280x720 at 30 fps, but those values are only defaults. Once `onInitialize` runs, the class saves the sender in `m_sender` and overwrites the defaults with the suggestion:

```cpp
m_sender = sender;
m_width = suggest_cap.width;
m_height = suggest_cap.height;
m_fps = suggest_cap.frame;
```

The field named `frame` holds the frame rate.

`onPropertyChange` carries the supported list again together with a new suggestion, this time passed by value, and it has no sender argument. The example responds by copying the new `width`, `height` and `frame` into the same three members, so its stored settings follow the most recent suggestion from the SDK.